**Timing invitations for a future start date**

An onboarding script invites a new hire to the company's Claude Console organization a month before her first day. By the time she starts, the invitation has lapsed, and no configuration could have extended it. Scheduling the send within three weeks of when she will accept avoids the problem. The cause is the expiration rule for organization invites, which the Admin API manages: they expire after 21 days, a period that isn't configurable.